**Q: One of my mod's tests is slow and keeps running out of time under `claude plugin test`. Is there a time limit, and can I extend it?**

There is one, and you can change it. Each test that `claude plugin test` runs for a Claude Code mod is limited to 5 seconds unless the test sets `timeoutMs`. The limit applies to one test and not to the whole run, so a suite of many quick tests isn't affected by it.

Set `timeoutMs` in the slow test to give it a longer limit. Tests that don't set it keep the 5-second default. The command runs the files in your mod's directory whose names end in `.test.ts` or `.test.tsx`, and those files are optional.